**Questions and answers: personalizing Claude Code (versions 2.1.71 to 2.1.75)**

*Can a Claude Code session be marked visually?*
Yes. Version 2.1.75 added the `/color` command, open to all users, which sets the color of the prompt bar for a session. The same version started displaying the session's name on the prompt bar when `/rename` is used.

*Is the voice activation key fixed?*
No. Its default is space, and version 2.1.71 made it rebindable through the `voice:pushToTalk` keybinding in `keybindings.json`. A combination of a modifier and a letter, for example `meta+k`, does not interfere with typing.

*Can auto-memory be stored in a directory of the user's choosing?*
It can. The `autoMemoryDirectory` setting, which arrived in 2.1.74, configures a custom directory for auto-memory storage.

*What helps Claude tell old memories from recent ones?*
Memory files gained last-modified timestamps in 2.1.75. They were added to help Claude reason about which memories are fresh and which are stale.

*Is there a programmatic way to open Claude Code in VS Code?*
Version 2.1.72 added a URI handler for this purpose:

```
vscode://anthropic.claude-code/open
```

It opens a new Claude Code tab. Two query parameters are accepted, `prompt` and `session`, and both are optional.

*Which release brought which option?*
In order: `voice:pushToTalk` came in 2.1.71, the VS Code URI handler in 2.1.72, `autoMemoryDirectory` in 2.1.74, and `/color`, the prompt-bar name and the memory timestamps in 2.1.75.